The "Admin Console" badge appears beside keys in the configuration reference for Claude Desktop on 3P (third-party). A badge marks another kind of deployment that the key also works with, in addition to the default routes of an MDM profile, the local configuration file and a bootstrap server, which apply unless a label in the key's entry says otherwise. Most keys in the Connection category carry the Admin Console badge, for example `inferenceProvider` and `inferenceGatewayBaseUrl`, while some, such as `egressProxyUrl`, have none.